A developer who wants a short preflight check on a Zoom integration, or a checklist to follow while debugging one, can find a 5-minute version in the partner-built Zoom plugin for Claude (repository anthropics/knowledge-work-plugins). It belongs to `zoom-general`, the plugin's cross-product reference skill, whose Operations heading links to it under the file name `RUNBOOK.md`.